**Getting an MCP access token without a browser redirect**

An access token for a Model Context Protocol (MCP) server can be issued with no browser redirect and with no user taking part. The client goes straight to the authorization server and proves who it is, presenting a signed JWT assertion or a client ID with its secret. These credentials belong to the application and replace delegated user credentials. This way of authenticating comes from MCP's OAuth Client Credentials extension.